How large must a score difference between two Claude API configurations be before an eval can resolve it? To answer, take the baseline run as it was really executed, with its n cases and R repetitions per case, and work out the 95% confidence interval for the paired difference on the metric you are targeting. Half the width of that interval is the number you want, and it is called the eval's noise floor.